**Q: I deployed our Claude Code sandboxing policy on the Windows side. I assumed Claude Code running inside WSL2 on those machines would pick it up by itself. Is there a step I missed?**

There is one more key to set. For Claude Code in WSL2 to read a managed policy that you deployed on Windows, set `wslInheritsWindowsSettings` to `true`. You can put it in either of two places: the HKLM registry or the Windows managed settings file.

```json
{
  "wslInheritsWindowsSettings": true
}
```

Also install `bubblewrap` and `socat` in WSL2, because Bash sandboxing needs both. If your policy sets `sandbox.enabled` and `sandbox.failIfUnavailable` to `true`, Claude Code in WSL2 exits at startup when either package is missing.